**Q: I'm new to all this and keep seeing the phrase "Claude Startup Stack." Is that some kind of software framework?**

It is a set of member benefits, not a framework. Anthropic introduced the Claude Startup Stack with its October 6, 2026 expansion of Claude Startups, the program for founders building companies on Claude. The Stack covers the tools a startup runs on, in areas ranging from sales to design to data engineering. The benefits take the form of discounts and credits, and they come from companies that are building with Claude. Those partner companies provide the offers, so each one is subject to the partner's terms, and a member company may not be able to receive or combine all of them.